**Creating, updating and deleting Zoom Events tickets**

Three Zoom Events APIs change tickets: Create tickets, Update ticket and Delete a ticket. Retrieval is kept separate, since the get and list ticket APIs sit under `zoom_events_tickets:read` and `zoom_events_tickets:read:admin`. The classic OAuth scopes reference in the partner-built Zoom plugin for Claude attaches the three changing APIs to `zoom_events_tickets:write` ("Create event tickets") and to `zoom_events_tickets:write:admin` ("View and manage event tickets information").